Traffic blurbs at a local radio station used to come back with no reasoning step. The producer who maintains the script never asked for one, changed the model from Claude Sonnet 4 to `claude-sonnet-5-6`, saw no errors, and now wonders why each blurb takes longer and uses more output tokens.

The cause is what an absent `thinking` field means. On Claude Sonnet 4.6, Sonnet 4.5, Sonnet 4 and Haiku 4.5, a Messages API request without that field runs without thinking. On Claude Sonnet 5.6, the identical request runs with adaptive thinking, where the model decides when and how much to reason, and nothing in the way of an error announces the change.

Thinking can't be turned off on Claude Sonnet 5.6. The producer can reduce it with `output_config={"effort": "low"}`, raise `max_tokens`, and make the script handle thinking blocks in responses.